Enterprise Frontier Safeguards (EFS, in beta) lets each workspace use its own customer-owned bucket on Claude Platform and on Claude Platform on AWS. You select the bucket for each workspace in the Claude Console. Google Cloud Storage comes with an extra step: talk to your Anthropic account team first, because Anthropic limits the number of buckets and workspaces.